To keep latency low between Anthropic and your encryption key, look up the lowest-latency regions on the setup page for your key management service (KMS). Location matters because, for Claude Platform and Claude Enterprise, all encryption operations are processed by Anthropic in US regions. Placing the key outside the US is permitted under customer-managed encryption keys (CMEK), and the price of doing so is some added latency.